**Client timeout with Resumable Messages**

The client timeout is the limit that a client may place on the time of a whole request. With Resumable Messages, the beta Claude API feature that continues a paused turn through a resumption token, this limit should equal or exceed the server timeout, which is one of the points where the API can pause a turn. That setting makes the client wait for the response. The rule covers manual resuming and also the case where the SDK resumes automatically.